Designing the database for a car-parts catalogue search, an engineer has to declare a numeric column type for each vector value. A first draft uses an unsigned byte, and the engineer needs to know what numbers the embedding service can send back before the index starts feeding Claude.

The service is Voyage AI, a third-party provider of embeddings (vectors that represent text), used because Anthropic offers no embedding model. On supported Voyage AI models, the `output_dtype` parameter sets the data type:

| Value | Each number | Range or note |
| --- | --- | --- |
| `float` | 32-bit (4-byte) single-precision float | Default; highest precision and retrieval accuracy |
| `int8` | 8-bit (1-byte) integer | -128 to 127 |
| `uint8` | 8-bit (1-byte) integer | 0 to 255 |

An unsigned byte column matches `uint8` but cannot hold negative `int8` values. Leaving the parameter unset returns `float` values, which need four bytes each.